To locate every field on a non-fillable PDF form when structure extraction has found only most of them, the pdf skill in anthropics/skills gives Claude an order of work. Fields that appear in form_structure.json come first and use the extracted coordinates, the method named Approach A. Next, the PDF is turned into page images so the missing fields can be seen. Those fields are then pinned down with zoomed crops, the zoom refinement technique borrowed from Approach B (visual estimation). The skill's FORMS.md guide sets out this sequence as its Hybrid Approach.